`claude-mail-style` is an IndexedDB database used only by Claude for Outlook, the Outlook add-in of Claude for M365. It holds three things: the learned writing style, draft preferences, and a scratchpad. The database sits in browser storage on the user's own device, inside the signed-in user's operating system profile, and its contents are scoped to one user.